**When the Claude developer portal refuses a storage provider's host**

Serving files from a host on the developer's own domain is the fallback if the developer portal won't take a storage provider's host for a Claude connector. Before it comes to that, the entry should be the host's exact name, and the developer should be ready for a reviewer to request confirmation of ownership. These rules for file transfers, a feature built on an experimental MCP extension, cover a bucket or account host that lives on the provider's domain.